A QA lead had dialed his coding assistant down for quicker replies. Now a change has arrived that missed one file, and the test suite was never run.

According to Lydia Hallie's July 7, 2026 article on Claude Code, these symptoms point to the effort level rather than the model. Effort level controls how much work Claude does on a request overall: how many files it reads, how much it verifies, and how far it pushes before checking in. She recommends a higher level when Claude got something wrong by skipping a file, not running the tests, or not double-checking its work. In her framing, Claude didn't try hard enough, which is different from not knowing enough.

The advice is most relevant when the user selected an effort level below the model's default, as the QA lead did, so raising it is his next step.